**Using a Bash status line script on Windows**

*I've got a `.sh` status line habit from Linux. Can Claude Code on Windows run one, or do I need to port it to PowerShell?*

It can run one directly, provided Git Bash is installed. Point the `statusLine` setting at the script:

```json
{
  "statusLine": {
    "type": "command",
    "command": "~/.claude/statusline.sh"
  }
}
```

The script receives JSON session data on stdin, and `grep` plus `cut` are enough to pull out simple fields:

```bash
#!/usr/bin/env bash
input=$(cat)
cwd=$(echo "$input" | grep -o '"cwd":"[^"]*"' | cut -d'"' -f4)
model=$(echo "$input" | grep -o '"display_name":"[^"]*"' | cut -d'"' -f4)
dirname="${cwd##*[/\\]}"
echo "$dirname [$model]"
```

The `dirname` line strips everything up to the last forward slash or backslash, leaving the folder name. Without Git Bash, Claude Code runs status line commands through PowerShell instead.